**Q: I'm looking for `form-generation` in the legal-clinic plugin. Where did it go, and what skills are in there now?**

`form-generation` is one of two deprecated skills in Claude for Law School Clinics (`legal-clinic` in Anthropic's claude-for-legal repository), and it redirects to `/draft`. The other, `plain-language-letters`, redirects to `/client-letter` plus `/status client`. The plugin has 13 skills: cold-start-interview, build-guide, ramp, client-intake, draft, memo, research-start, status, client-letter, supervisor-review-queue, deadlines, client-comms-log and semester-handoff. The draft skill handles first-draft generation from practice-area templates, explicitly as a starting point. Client-letter produces routine correspondence from templates, and status writes case summaries for a client, internal or court audience.